**Console wizard or Admin API: two routes to one Okta issuer**

Anthropic needs three resources before an Okta workload can call the Claude API through Workload Identity Federation: a federation issuer (the registered Okta authorization server), a service account, and a federation rule that maps Okta tokens to that account. The prerequisite is permission to create all three in the Claude Console for the Anthropic organization.

| | Claude Console | Admin API |
|---|---|---|
| Starting point | Workload identity page, `platform.claude.com/keys/workload-identity` | Requests carrying the issuer and rule values |
| Actions | Click **Connect workload**, select **Custom OIDC** | Send the values |
| Issuer and rule values | Same as the API | Same as the wizard |

On the Console route, the wizard goes through registering the issuer, creating the service account and creating the rule, and it creates those resources itself. **Custom OIDC** is the option to select for Okta.

Either route needs two decisions about the issuer. The first is its URL, which is the Okta custom authorization server's address, `https://<your-domain>.okta.com/oauth2/<auth-server-id>`. For Okta's built-in default server the path is `/oauth2/default`. The second is how Anthropic obtains signing keys, and for Okta the answer is discovery mode.

```json
{
  "name": "okta-prod",
  "issuer_url": "https://acme.okta.com/oauth2/aus1a2b3c4d5e6f7g8h9",
  "jwks": { "type": "discovery" }
}
```

With `"type": "discovery"`, Anthropic locates the key set (JWKS) in two moves: it reads Okta's `.well-known/openid-configuration` document, then fetches the keys from the `jwks_uri` that the document advertises.